Publishers of an MCP Server Card, the pre-connection metadata document for a Model Context Protocol server, are free to place it at any unreserved URI under SEP-2127 (created 2026-01-21). For those who want the recommended spot, the proposal set one aside, formed by taking the server's streamable HTTP URL and appending `/server-card` to it:

```text
<streamable-http-url>/server-card
```